Must `r.http_response.json()` and `r.http_response.iter_bytes()` be rewritten during an upgrade of the `anthropic` Python SDK to 1.x? No. These 0.x forms keep working on a `.with_raw_response` result and can stay. What 1.x adds is a shorter path that skips `http_response`. JSON decoding is `r.json()` on a sync client and `await r.json()` on an async one. Iteration uses `r.iter_bytes()`, `r.iter_text()` or `r.iter_lines()`, which async code consumes with a loop such as `async for chunk in r.iter_bytes():`.